Client-side tracking under a task budget means adding up token usage from every request in the agentic loop. Task budgets are a Claude API beta (header `task-budgets-2026-03-13`) that give Claude an advisory token allowance and a countdown. The sum a client computes might not match the budget Claude is tracking if the full conversation history goes out on each follow-up. The reason is that the countdown reflects tokens Claude has processed in the current loop, not tokens resent between requests.